**Questions that come up after the migration check passes**

These answers concern `limited` cloud sandboxes in Claude Managed Agents, a beta feature that uses the `managed-agents-2026-04-01` header. The *migration* is the six-step procedure for moving Claude API calls out of such sandboxes.

*The final check is clean, but a search for `sk-ant-` still finds our own API key. Is there more to do?*

Yes. A key owned by the session's organization, meaning the organization that runs the session, is dealt with in a job of its own. That job has two parts: get the Claude API calls that still use the key out of the sandbox, and remove the key.

*Can we put the key in a vault and call it done?*

No. Keys from the session's organization should be removed even when a vault holds them, and so should vaulted keys from trusted organizations.

*We added a partner as a trusted organization. Are its keys allowed to stay for good?*

Trust makes the partner's API keys and access tokens work in your sandboxes, and the migration leaves its keys alone. They should come out all the same, in the separate job that clears your own keys, along with the calls that depend on them. The agent's tool settings, approvals, and budget don't apply to calls made with a trusted organization's credentials.

*Where can a call run once it leaves the sandbox?*

When the agent needs the result during the session, a narrow custom tool fits, one that your application runs and whose input it checks. A self-hosted worker runs on your own infrastructure. Calls that pass work between agents can use multiagent orchestration if the agents can run in the session's organization and safely share one sandbox, its files, and its vault credentials. Everything else runs from your own machine, CI, or servers.